**Beginner question: what does it mean that Claude's streaming events are "named"?**

The Claude API streams with server-sent events (SSE), a web standard for pushing a series of events from a server to a client. SSE allows two styles. A data-only event carries just its data, and a named event also carries a name that says what kind of event it is.

Claude API version `2023-06-01` introduced a new streaming format in which all events became named events rather than data-only ones. A client reading that format should therefore parse the event name along with the data. Anthropic may add new streaming event types within a version, so expect that an unfamiliar one can turn up.